# Briefing: Scheduled Agents in Three Claude for Legal Plugins

**Subject.** Anthropic's Claude for Legal separates slash commands, which a person runs, from scheduled agents, which are markdown files under `<plugin>/agents/` with a cron-style schedule. This briefing covers the agents in commercial-legal, corporate-legal and employment-legal, and the commands and skills that work beside them.

**commercial-legal has three agents.**
- renewal-watcher makes a weekly sweep of the renewal register.
- deal-debrief surfaces signed agreements with deviations each week.
- playbook-monitor proposes a playbook update when a clause has drifted.

On demand, `/commercial-legal:renewal-tracker` lists contracts with cancel-by deadlines within 90 days, and `/commercial-legal:review-proposals` is where pending playbook proposals get reviewed and approved. A lawyer following up on a contract can use `/commercial-legal:amendment-history` to trace changes through the base agreement and amendments, or `/commercial-legal:escalation-flagger` to route an issue and draft the ask.

**corporate-legal has one agent.** The dataroom-watcher monitors uploads to the virtual data room (VDR) and posts checklist status. It should not be confused with the plugin's three command-less skills. Those are board-minutes (board or committee minutes in house format), deal-team-summary (diligence findings aggregated into a deal briefing) and ai-tool-handoff (detection of Luminance or Kira and QA of bulk-tool output).

**employment-legal has one agent.** The leave-tracker agent is a weekly monitor of open leaves with hard deadlines. It shares its name with the `/employment-legal:leave-tracker` command, which checks open leaves for deadline alerts. New leaves enter the leave register through `/employment-legal:log-leave`.